**One of our workspaces on Claude Platform on AWS carries Zero Data Retention data. Can IAM keep it to live request/response calls only, or do I have to lock the whole thing?**

You don't need to lock all of it. Claude Platform on AWS maps each API route to its own IAM action, so a feature-lockdown policy can target just the two features in question. Deny `aws-external-anthropic:CreateBatchInference` and `aws-external-anthropic:CreateFile` on that workspace's ARN, and batch submission and file upload stop there while synchronous inference stays available. This pattern suits a workspace whose Zero Data Retention (ZDR) data must not persist server-side. Two cautions apply: the Deny stops creation only, and it grants nothing by itself, so an Allow policy such as `AnthropicInferenceAccess` has to sit beside it.